Who is on shift on a particular day, how much annual leave an employee has left, and whether an employee meets working-time compliance before the next shift is booked are all questions that a user can put to Claude without changing tabs. These three examples come from the Claude marketplace listing for Planday, an early-access integration. Its stated aim is to save time and streamline daily operations by placing workforce insights inside the user's workflow.